Claude Opus 4.8 tends to write in a direct, opinionated style. It keeps validation-forward phrasing, wording that leads by affirming the user, to a minimum, and it uses emoji sparingly. Prose style on long-form writing might shift with any new model, so a product that relies on a specific voice should re-evaluate its style prompts against the Claude Opus 4.8 baseline.